The `action` field in a hookify rule says what to do when the rule matches. It is optional in the frontmatter format of Anthropic's hookify plugin and takes one of two values. `warn` shows the rule's message but allows the operation. `block` prevents the operation for PreToolUse events, or stops the session for Stop events, as the writing-hookify-rules skill describes it. A rule that omits `action` defaults to `warn`.

```yaml
action: warn
```